**From recovery action back to stop reason**

Continuing the turn with no tool executed is correct in one case, `pause_turn`. Stopping is correct in two, `refusal` and `schema_enforcement_failed`. Sending the request again with more output room answers `max_tokens`, while cutting the conversation down answers `model_context_window_exceeded`. These are the responses for a Claude API client whose tools set `eager_input_streaming`, and they share one constraint: since the `stop_reason` is not `tool_use`, any tool input received may be incomplete and must not be run.